While comparing options for his team, a platform lead at an insurance software firm studies which Claude Code features come with each subscription tier. His developers, however, all use Claude models from the Amazon Bedrock catalog with `CLAUDE_CODE_USE_BEDROCK` set, and he can't work out which tier they count as.

None of the tiers applies to them. Feature availability by subscription plan (Pro, Max, Ultra, Team, and Enterprise) matters only when someone signs in to Claude Code with a claude.ai account. For people who authenticate through a cloud provider or an Anthropic Console API key, the provider determines which features Claude Code can reach, so he should look at what Amazon Bedrock supports.

The plan comparison also has an exception for claude.ai sign-ins: in Enterprise organizations with the HIPAA configuration applied, some of the plan features are turned off.